Capacity planning for `speed: "fast"` traffic on the Claude API should add two Opus models together. On platforms where both have the feature, requests to Claude Opus 5.5 and requests to Claude Opus 5.6 draw on a single limit, so usage of one leaves less for the other. Plans that involve Claude Opus 5 should note that the feature is in research preview for that model. The shared limit is the fast mode rate limit.